**Decision guide: will `/login` fix a Claude apps gateway error in Claude Code?**

When you sign in to Claude Code through a Claude apps gateway, four messages concern that sign-in. Running `/login` clears three of them.

**`Cloud gateway session expired — run /login to reconnect.`** Yes. The session saved on this machine expired and couldn't be renewed, or the gateway stopped accepting it, which can happen after the gateway's JWT secret is replaced. At interactive startup the line means that the session opened signed out of the gateway, and it can also appear mid-session. Run `/login` and finish the browser sign-in.

**``Cloud gateway <url> no longer accepts this session. Start `claude` and sign in again with /login.``** Yes, from an interactive session. Claude Code exits with this message in a non-interactive run, a background or other unattended session, or any `claude` subcommand except `claude auth`. Start `claude` in the same environment, run `/login`, and rerun your command.

**`Sign-in timed out while waiting for you to continue. Try again.`** Yes. The account confirmation stayed open past the sign-in's expiry and the gateway issued no refresh token, so nothing was stored. Run `/login` again and confirm the account before the sign-in expires.

**`Gateway refused the request · signing in again won't change this — check with your gateway administrator · API Error: 403 ...`** No. The gateway or its upstream refused the request, so ask the gateway administrator to look it up. The `API Error:` tail holds the refusal that the gateway returned.

Check your version if a login prompt keeps returning. Before v2.1.273, that 403 appeared as the generic `Please run /login` or `Failed to authenticate`, and a new sign-in left the refusal in place.